"Can a customer cut us off, or is that only up to us?" asks the product owner of a dog-training video library. Her app logs people in with Claude and stores a long-lived token for each, so that it can renew their identity without another login.

Either side can. In Sign in with Claude, a beta service, that stored token is a refresh token, obtained by turning on **Offline access** on the app's **Permissions** tab and putting `offline_access` in `scope`. It belongs to a sign-in connection, and both the app's developer and the user are able to end that connection. Her team therefore shouldn't treat a saved `refresh_token` as something only they control.

Lost access deserves a plan as well. Anthropic doesn't notify the app when a user deletes their Claude account, and every account should have another way to log in.